A container-port scheduling company has three token signers whose workloads call the Claude API. One publishes a standard configuration document at its issuer address, one exposes only a URL with its keys, and one is a dockside Kubernetes cluster that the internet cannot reach.

Each is registered as a Workload Identity Federation issuer with a JWKS source, the setting that tells Anthropic how to get the public keys that verify JWT signatures:

| Provider | JWKS source |
|---|---|
| Serves `/.well-known/openid-configuration` at its issuer URL | `discovery` (the default) |
| Has a JWKS endpoint to point at directly | `explicit_url` |
| Is unreachable from the public internet | `inline`, with the key set uploaded |

The first signer keeps the default, the second uses `explicit_url`, and the dockside cluster uses `inline`. Any URL that Anthropic fetches must be `https` on port 443 with a public DNS hostname.